Backing up a directory, searching source files and inspecting data files are all jobs that a shell command can do. `tar -czf backup.tar.gz ./data` creates a backup, `find . -name "*.py" | xargs grep "pattern"` searches files, and `wc -l *.csv && ls -lh *.csv` processes CSV data. To let Claude request such file operations through the Claude API, a developer includes the bash tool and has the application execute the commands in its own bash session.